**The 60 KB telemetry truncation limit and log correlation in Claude Code**

Content attributes in Claude Code's OpenTelemetry output are subject to a 60 KB truncation limit, and version 2.1.214 made that limit configurable through `CLAUDE_CODE_OTEL_CONTENT_MAX_LENGTH`. For correlating log events at the level of individual messages and for tracing tool provenance, that release also put three new attributes on log events:

```
message.uuid
client_request_id
tool_source
```